Field notes from a nature reserve's camera traps are turned into visitor newsletter items by a job that calls the Claude API. Its developer created a permission named `anthropic.access` on the Okta server and ticked Okta off her checklist. A colleague asks where it says that this particular job may use that permission.

Defining the scope is only one step. For Workload Identity Federation, which exchanges an Okta-issued token for a short-lived Anthropic access token, the Okta custom authorization server also needs an access policy. That policy must contain at least one rule that allows the service app, the job's machine identity in Okta, to request the scope.

She returns to the same custom authorization server that holds the scope, creates an access policy, and adds a rule letting her service app request `anthropic.access`.